### Why Claude Code's Bedrock setup wizard stalls waiting for AWS

A network or proxy that holds up traffic to AWS is one frequent reason the Bedrock setup wizard in Claude Code times out while verifying credentials, and the SSO token refresh is among the requests that can get stuck. Another is a credential helper sitting at a prompt that is invisible to you. More time is the right remedy in a single case: the helper configured in your AWS profile has a legitimate need for longer than the default 60 seconds to prompt you. For that case, set a higher value in milliseconds with `CLAUDE_CODE_AWS_CHAIN_RESOLVE_TIMEOUT_MS`.